Devon makes indie games and is watching his character dig in the Agent Battle workshop when the camera view turns blank blue underground. He wants to find the code that runs the player and the game world on his own machine.

It is in `bot/`, inside the `agent-battle/` directory of Anthropic's `anthropics/cwc-workshops` repository. That directory contains three things: the mineflayer bot (the Minecraft player that the cloud agent drives), the Minecraft server, and the relay client. The bot connects outbound to the event server, and the cloud agent reaches it through that connection, so nothing on Devon's machine is exposed to the internet.

His blue screen is prismarine-viewer issue #250, which doesn't render y<0. `npm install` runs a postinstall patch. With an old `node_modules`, he applies the patch from `bot/` and then hard-refreshes (Cmd-Shift-R):

```bash
(cd bot && node patch-viewer.cjs) && ./setup.sh --restart
```